A software lead at an insurance company has a rules system that calculates correctly but explains nothing in plain language. She asks whether anyone has paired in-house expertise of that kind with a language model, and what each side contributed.

Intuit did this for TurboTax. According to Anthropic's case study, Intuit combines Claude's natural language capabilities with its own proprietary tax knowledge engine. That engine codifies more than 100,000 pages, including descriptions and interpretations of the tax code.

The stated result is that consumers receive more comprehensive, precise and helpful generative AI-powered explanations throughout the tax filing experience. For her notes, the pairing has two parts: the extensive tax knowledge engine belongs to Intuit, and Claude supplies the natural language capabilities.